What Claude Managed Agents (beta) sessions consume is counted in your organization's overall figures in the Claude Console. Two pages include it: Cost, at `platform.claude.com/spending/cost`, and Usage, at `platform.claude.com/spending/api-usage`. If the totals climb and you want to see the tokens split across your agents, open the Usage page and choose **Agent** in the **Group by** setting.